**Four mistakes to avoid when a planning assistant upgrades to Claude Opus 5.6 mid-project**

Consider a Claude API assistant that drafts database migration plans and moves its open conversations to Claude Opus 5.6.

**Mistake 1: discarding the earlier reasoning.** Thinking blocks, which hold a model's reasoning, don't need to be thrown away. A conversation keeps its reasoning when it moves to Claude Opus 5.6 from Claude Opus 5.5, Claude Sonnet 5.6, Claude Fable 5.2, or Claude Mythos 5.2. Claude Opus 5.5 differs here: blocks from those last three models are unreadable to it.

**Mistake 2: copying the model's estimate into the team schedule.** The API tells Claude Opus 5.6 its approximate writing speed in a short system prompt note, and the model's rough time estimates rest on that speed. For a task that you assign, the estimate usually treats the model as the worker. Rollout waits and timelines might be missing from the plan altogether. Ask directly, for example: "Include a timeline. Our two database administrators will run each step."

**Mistake 3: treating the speed note as weightless because it's free.** The note's text doesn't appear in what you pay. It does count toward the context window, and toward a task budget if the assistant has one.

**Mistake 4: building a screen that shows titles and summaries together.** Setting `display: "titles"` lets Claude Opus 5.6 stream brief titles about its current work, which suits a progress line while a long plan takes shape. Thinking titles substitute for the thinking summary, so choosing them means giving the summary up. The feature is in beta on Claude 4 and later models.